**In Claude Code Base Action, `bun run format` only reports formatting problems without touching my files, right?**

No, that mixes up two scripts. In Claude Code Base Action, the GitHub Action for running Claude Code in workflows, `bun run format` formats the code with Prettier, while `bun run format:check` is the one that checks the formatting. The contributing guide lists four development scripts in total:

- `bun test` runs all tests.
- `bun run typecheck` type checks the code.
- `bun run format` formats code with Prettier.
- `bun run format:check` checks code formatting.